**`speed: "fast"` everywhere: keep or delete?**

*We set `speed: "fast"` on Claude Opus 5 in direct Messages API calls on the Claude API and also in a Claude Managed Agents agent. What survives the move to Claude Fable 5.2?*

Treat the two differently. In Messages API requests on the Claude API, keep `speed: "fast"` only when fast mode is available for the model you're moving to. Claude Fable 5.2 supports it there. If you keep it, re-baseline cost: fast mode is $16 USD per million input tokens and $80 USD per million output tokens, against $10 USD and $50 USD for Claude Opus 5. In Claude Managed Agents, remove `speed: "fast"`. The `fast-mode-2026-02-01` beta header isn't needed for Claude Fable 5.2, though requests that send it keep working.